# A conversation about `web_fetch` options in Claude Managed Agents

*Two developers are configuring the agent toolset in Claude Managed Agents, a beta feature that uses the header `managed-agents-2026-04-01`.*

**Ines:** My Messages API requests put `allowed_domains` on the web tools. Do I learn new field names here?

**Tomas:** No. Managed Agents uses the same `allowed_domains` and `blocked_domains` fields. The limits differ, though. How long is your list?

**Ines:** Ninety domains, and several look like `example.com/blog`.

**Tomas:** Both are problems. A list here stops at 64 domains, and a domain listed for `web_fetch` cannot have a path. A fetch list looks like this:

```json
"allowed_domains": ["example.com", "example.co.uk"]
```

**Ines:** I also set `citations`, `cache_control` and `max_uses` on those tools.

**Tomas:** Leave all three out. The toolset's `web_search` and `web_fetch` entries don't offer them.

**Ines:** What else can I tune?

**Tomas:** `max_content_tokens` caps how much fetched page content `web_fetch` adds to the context, and `user_location` localizes `web_search` results.

**Ines:** We run a multiagent session. If two agents set different caps, does the smaller one win?

**Tomas:** Those two settings are never merged. A thread looks at its own tool configuration first. When nothing is set there, it uses the value of the agent that called it, and failing that, the current configuration of the session's agent.

**Ines:** So my Go code sets `MaxContentTokens` only on the agents that need a different cap.

**Tomas:** Yes, and the other threads inherit a value in that order.